Deals, pipelines, mail, shared drives, teams, mentions and threads all appear in the tool names of one Claude marketplace plugin, Ambiguous. CRM work is covered by `add_deal_line_item` and `add_pipeline_member`. Mail has `add_forwarding_address` and `add_mail_thread_comment_reaction`. For collaboration, the listing shows `add_shared_drive_member`, `add_team_member`, `ack_mentions_activity` and `ack_thread_activity`. The plugin belongs to the Ambiguous workspace, which its listing describes as built for human-AI collaboration.